**Long-time Claude Code user here. I think I had it through npm ages ago on this Linux box. How do I find leftovers?**

There are two npm-based installs to look for on macOS or Linux. A legacy local npm install of Claude Code lives in `~/.claude/local/`:

```bash
ls -la ~/.claude/local/
```

`No such file or directory` means nothing is installed at that location.

An npm global install is checked separately, using the package name `@anthropic-ai/claude-code`:

```bash
npm -g ls @anthropic-ai/claude-code 2>/dev/null
```

If either one exists alongside another Claude Code installation, keep only one, since multiple installs can cause version mismatches or unexpected behavior. The native install at `~/.local/bin/claude` is the recommended choice.